**We linked our AWS account to Anthropic for Bedrock. That link is Bedrock-only, right?**

No, it's broader than that. A linked cloud account is one you've proved you administer, so that your Anthropic organization's approved programs can apply there. For an AWS account, the link covers two platforms in that account: Amazon Bedrock and Claude Platform on AWS.

If you set up Claude Platform on AWS after linking, a refresh verifies the account again and links its new Claude Platform organization to yours. Open the account on the **Linked accounts** page of the Verification Portal, where organizations request Anthropic's programs, and click **Refresh**. The button appears only if you linked the AWS account with the standard link-a-cloud-account steps. You can't undo that link yourself, so check for reasons to wait first.